**Claude Opus 5.5 sits in the middle of our pipeline: cheaper models draft, it reviews, another model finishes. Where does reasoning survive?**

Check each direction separately, because the lists differ.

Coming in, Claude Opus 5.5 reads thinking blocks from Claude Opus 5, from earlier Opus, Sonnet and Haiku models, and from Claude Sonnet 5.5 and Claude Haiku 5.5. A draft from any of those keeps its reasoning. Blocks from Claude Fable or Claude Mythos models aren't read.

Going out, the only other models that read Claude Opus 5.5's blocks are Claude Fable 5.1, Claude Mythos 5.1, Claude Fable 5.2, Claude Mythos 5.2, Claude Opus 5.6 and Claude Sonnet 5.6. Finishing on Claude Sonnet 5.5 or Claude Haiku 5.5 therefore drops them as `model_binding_mismatch`, though the request returns 200. These rules hold on every platform that offers both models.